**Where to send a Claude batch when working through AWS**

To have many Claude Messages API requests processed at once through AWS, a developer posts them to a hostname built from three pieces: `aws-external-anthropic`, the AWS region and `api.aws`. With the region held in the shell variable `$AWS_REGION`, the complete address is `https://aws-external-anthropic.$AWS_REGION.api.aws/v1/messages/batches`. Sending a POST there is the Create a Message Batch call on Claude Platform on AWS, and this host takes the place of `api.anthropic.com` from the Claude API version of the request.